A craft brewery runs its taproom chatbot on Kubernetes and its batch-log assistant on an old virtual machine. Both call the Claude API, and the one developer wants to know whether the same token-renewal tool can serve both.

spiffe-helper covers both cases under Anthropic's Workload Identity Federation. It fetches a JWT-SVID, the signed identity token issued by SPIRE, from the SPIRE Agent socket, writes it to a file, and refetches it before expiry. The deployment form depends on the platform.

In Kubernetes, the helper runs as a sidecar container and shares a memory-backed `emptyDir` volume (`medium: Memory`) with the application container, which keeps the bearer token off the node's disk. On VMs and bare metal, it runs as a system service alongside the workload, and both are pointed at a shared directory. The chatbot gets the sidecar and the batch-log assistant gets the service.